**Finding broken thinking history before paying for a replay**

Replaying captured conversations through the Claude API's `/v1/messages` is billed, so a free check belongs ahead of it. The question is whether an application's history edits invalidate thinking blocks on models with preserved thinking, such as Opus 5.5+ or Claude Mythos 5.1. Sending the captures with `prefix_mismatch_behavior` set to `error` turns a mismatch into a 400, and those 400s show where conversations break. The endpoint for this pass runs the same conversation check at no cost and without sampling any output: `/v1/messages/count_tokens`.